**Q: Am I right that tests and examples in the Anthropic C# SDK can skip `.ConfigureAwait(false)`?**

Yes. REVIEW.md in anthropics/anthropic-sdk-csharp has reviewers report as Important an `await` with no `.ConfigureAwait(false)` in a library project under `src/`, and it names what the rule leaves out: `src/Anthropic.Tests`, `examples/` and `await foreach`. The test project is excluded even though its path is under `src/`. A line like this one would be reported in a library project and would pass this rule in `examples/`:

```csharp
var message = await client.Messages.Create(parameters);
```